**Why ffmpeg needs format flags for Zoom raw captures**

Playing or converting media recorded by a Zoom meeting bot on Linux requires telling ffplay or ffmpeg exactly what format the file is in. The reason, as the Zoom plugin's Meeting SDK guide explains, is that the file carries no header describing itself. This applies to both kinds of raw output from the Zoom Meeting SDK for Linux: YUV video and PCM audio.

```bash
ffmpeg -video_size 640x360 -pixel_format yuv420p -f rawvideo -i video.yuv -c:v libx264 output.mp4
ffmpeg -f s16le -ar 32000 -ac 1 -i audio.pcm output.wav
```